A game studio finds an old credential that may still power its character-dialogue generator. Nobody is sure. The lead developer wants to switch it off, watch what breaks, and be able to switch it back.

The API keys page in the Claude Console (`platform.claude.com/keys/api-keys`) gives two ways to stop a Developer API key. **Disable** is reversible, because **Re-enable** turns the key on again. **Delete** can't be undone. For this experiment, **Disable** is the right choice, and **Delete** can follow once the key proves unused.

One setting can block the way back. While **Allow creating new API keys** is turned off, a disabled key can't be re-enabled. An organization admin controls that setting for the whole organization on the Console's Security page, so the lead should check it before counting on **Re-enable**.